**Q: I've been scrubbing every trace of ambiguity from my MCP server test questions, because I figured anything that might confuse the model is a flaw. Is that what the mcp-builder skill wants?**

Not entirely. The MCP Server Evaluation Guide in Anthropic's mcp-builder skill tells you to include ambiguous questions. These may be ambiguous in themselves, or they may require difficult decisions about which tools to call. The purpose is to put the LLM in a position where it could make mistakes or misinterpret the request. One condition holds throughout: despite the ambiguity, each such question must still have a single verifiable answer.